**Before my team adds the PayPal plugin to Claude, I'd like to know what's in it. Does any part run ahead of tool calls?**

One part does. The PayPal plugin for Claude includes a component named PreToolUse, and its marketplace listing on claude.com describes it in five words: "Runs before a tool call."

For a full inventory, PreToolUse sits alongside the PayPal Sandbox connector, which connects to mcp.sandbox.paypal.com, the skills paypal-best-practices and paypal-routing, and the slash commands `/doctor`, `/explain-error`, `/sandbox`, `/setup` and `/test-accounts`.